Supermetrics Ads & Marketing Analytics is a plugin listed in the Claude marketplace. Its listing describes its subject matter as advertising analytics, marketing reporting, PPC (pay-per-click advertising), paid social, SEO (search engine optimization) and organic social. The platforms it names are Google Ads, Meta Ads (Facebook, Instagram), GA4 (Google Analytics 4), TikTok Ads, LinkedIn Ads, Search Console, Shopify and HubSpot, followed by "150+ more".